**Q: My bookkeeper prefers files she can download, and I like reading things on screen. What formats can the Small Business plugin give us?**

Anthropic's brand-style skill offers six choices as a multiple-choice question. Visual artifacts are styled pages viewed in place, and they are the default. Word docs are DOCX files to download, and Markdown means plain .md files to download. Notion creates pages in your Notion workspace, and Canva creates Canva Docs in your Canva account, each needing its connector. The sixth choice is "best for the skill," where each skill in the plugin picks what fits its job. Claude skips this question if the owner only came to change colors and a preference is already stored.